The Site Ranking service of the Medidata connector in Claude supports location questions about clinical trial sites. Users can ask Claude for the physical address of top-performing sites in an indication, for the sites located in countries of interest, or for the number of top sites by country or region. They can also ask Claude to research site capabilities, such as tau PET neuroimaging equipment or the ability to perform lumbar punctures. Only Intelligent Trials/Study Feasibility subscribers have access, and queries must match their subscription.